A podcast-scripting tool on `claude-fable-5-1` had a small routine that subtracted an estimate for Claude's old reasoning from each size figure. The developer added it after swapping the tool list mid-session, reasoning that those thinking blocks would be discarded anyway. The figures came out too low.

The subtraction happened twice. Changing `tools` makes later thinking blocks fail the prefix check, the test that content before a block is unchanged. When token counting on the Claude API drops such blocks, for example with `thinking.block_binding.prefix_mismatch_behavior` set to `"drop_block"` under the beta header `anthropic-beta: thinking-binding-controls-2026-08-01`, their tokens are already left out of the returned count.

The routine can be deleted and the number used as returned. One limit remains: token counting returns no `input_transformations`, so the count doesn't say which blocks it excluded.